A new hire at a legal-research startup is adapting Anthropic's sample code so that law firms can approve paying for Claude usage from their own Claude organizations. The code contains a client ID and a redirect URI that clearly belong to an example app, and she searches the company's repository for the real values without success.

For Linked billing, in beta on the Claude API, both values come from the OAuth app's page in the Claude Console. She opens the page for the startup's app, copies its client ID and its redirect URI, and puts them in place of the sample's client ID and redirect URI. This substitution applies across the Linked billing samples: the SDK and CLI ones, the cURL requests to the Claude API, and the requests to `auth.claude.com`.